Token names, certificate fingerprints, and connector URLs related to a Claude Enterprise MCP tunnel are encrypted with Anthropic's key, even for an organization that brings its own. Tunnel names and certificate authority (CA) certificates are handled differently, with timing as the condition: those added during the period when the organization's key is active get encrypted with that key. This split applies to organizations using customer-managed encryption keys.